Detecting that a user has been disconnected from a session is something every application on the Zoom Video SDK for Web has to do, according to the Zoom plugin's event-handling guide in Anthropic's knowledge-work-plugins repository. The SDK client reports each change of connection state through one event, filed under Session in the guide's reference table. That event is `connection-change`, and handling it always is the first of the guide's key points.

```javascript
client.on('connection-change', (payload) => {
  if (payload.state === 'Closed') {
    console.log('Disconnected from session', payload.reason);
  }
});
```